An engineer at a logistics company finds that her classifier test runs take longer than she likes. She wonders whether she can send many more tickets to Claude at once, and what limits that number. In the Claude Cookbook guide "Classification with Claude" (May 19, 2024), the Python constant `MAXIMUM_CONCURRENT_REQUESTS` caps how many API requests run at the same time during evaluation, and the cap exists because of rate limits.

She should check the value in her own copy. The guide's prose says the constant is 1 by default, but its code sets it to 5:

```python
MAXIMUM_CONCURRENT_REQUESTS = 5
```

The constant is the default for `batch_size` in the guide's `evaluate` function, which runs a classifier over the test set. Users with a higher usage tier can raise it to speed up evaluation. The rate limits documentation lists each usage tier's limits, so she should look up her tier before increasing the number.